# Questions and answers on owner approval in payroll-prep

**What is the payroll-prep "Gotchas" file?**
It is a reference file in the payroll-prep skill of Anthropic's Small Business plugin, kept in the repository anthropics/knowledge-work-plugins. It lists mistakes that shortchange a person or pay a period twice, and it distinguishes payroll errors from accounting errors because they reach someone's bank account.

**Can Claude get all payroll anomalies approved with one confirmation?**
The skill says not to batch them. A prompt like "Three flags, all look minor, proceed?" gets a yes. Each flagged anomaly should be its own question, naming the person, the day and the dollars, with answers given one at a time and recorded. Thinking about one person at a time draws a real answer from the owner.

**A new name shows ordinary hours on the timesheet. Is that person included?**
Without a hire record, the skill tells Claude not to include the name and to ask first. It is either a new person nobody set up or an error, so Claude asks whether it is someone new or a name to match to an existing person. Paying now and sorting it out afterward creates a tax and classification problem.

**The owner approved the run sheet. Should Claude submit in Gusto?**
No. Claude is to stage the run, meaning prepare it without submitting, then report that it is ready in Gusto and let the owner press submit. Direct deposit is very hard to reverse once submitted, and the reversal is visible to the employee. The interval between staging and submitting is the last place to catch an error for free.

**Does write access to QuickBooks Payroll change that?**
It does not. The skill applies the same rule there, holding that write access is not permission to run payroll and that reversal in QuickBooks Payroll is no easier.